A recipe-planning app has an agent that looks up ingredient substitutions online. After the team tightened the network rules for the agent's container, searches began coming back with no results and every page read failed.

The cause is how Claude Managed Agents treats an environment with `limited` networking. That environment's `allowed_hosts` list, which names the hosts the sandbox may contact, also applies to the web tools in `agent_toolset_20260401`. `web_fetch` returns an error result for a URL on a host that `allowed_hosts` does not match, and `web_search` leaves out results from such hosts. When `allowed_hosts` lists no hosts at all, neither tool returns a page or a search result, which matches this team's symptom. The fix is to add the cooking sites the agent needs to the environment's `allowed_hosts`; each host added there becomes reachable from the sandbox as well.